Incoming support tickets need a category, a priority and a route. In Claude's marketplace, the Customer Support plugin addresses this by applying structured categorization and priority assessment to tickets as they come in. A team member who wants a ticket categorized and routed uses the plugin's `/triage` command.

```
/triage
```